**`tool_use_id` across SDK languages**

`tool_use_id` tells Claude Managed Agents (beta) which call a `user.tool_confirmation` event is answering. Its value is the ID of the tool-use event. Java names the field `toolUseId`, PHP names it `toolUseID`, and C# and Go name it `ToolUseID`. Next to it goes `result`, set to `"allow"` or `"deny"`.

```json
{"type": "user.tool_confirmation", "tool_use_id": "sevt_01def...", "result": "allow"}
```

The referenced event must have an `evaluated_permission` of `ask`. Pointing at any other event gets a 400 error from the API.